An operations lead at a logistics firm is filling in the permissions screen for a new Zoom app and wants to know which boxes to tick so that Claude can work with meetings, recordings and documents. For the main Zoom MCP connector, the partner-built Zoom plugin in Anthropic's knowledge-work-plugins repository gives a minimum recommendation. Use a General app, configure it for user-level OAuth, and put 7 MCP-specific granular scopes on that same app. A scope is a permission that the user approves during sign-in, and each one unlocks a particular tool or search. The seven are:

```text
ai_companion:read:search
meeting:read:search
meeting:read:assets
cloud_recording:read:list_user_recordings
cloud_recording:read:content
docs:write:import
docs:read:export
```

They cover four product areas: AI Companion, Meeting, Recording and Zoom Docs. Whiteboard MCP is outside this list and uses a separate scope set.